The tres-invoice-bill-matching skill in the TRES Finance plugin for Claude Code is built as a loop. After a successful match between a ledger transaction and an ERP invoice or bill, it asks "Match another?" and restarts from Step 2, where the user's input is identified. Step 1, the ERP check, runs only once per session. The chosen ERP's `id`, `integratedApp` and `companyName` are cached so that later steps and the loop can use them.